**Claude wrote a poem instead of calling my tool**

*My Messages API request includes a stock lookup tool. A tester asked for a haiku about autumn, and no tool call came back. Is that a bug?*

That is expected. Unless you set `tool_choice` yourself, it defaults to `{"type": "auto"}`, which means Claude chooses on every turn between calling a tool and replying directly. Two conditions lead to a call: the request matches what the tool's description says it can do, and the answer isn't already in the context. A haiku is a creative task, so Claude simply writes it. The same goes for stable knowledge and for conversational turns such as a thank-you. A question about a current stock price that hasn't come up in the conversation fits both conditions.